A developer looking for a dedicated "reasoning rate" on a Claude API bill won't find one. The tokens that Claude uses to work through a problem are folded into output tokens and priced like the answer text, even when none of them appear in the response. Producing the summarized version of that reasoning adds no charge. The feature billed this way is called thinking, so the model's output token price is the figure to use when estimating it.